Lucía indexes meeting notes for a film festival and highlights people, companies and cities by hand. She wants a list from Claude that says what each name is and where it appeared.

The named entity recognition example in the April 2024 Claude Cookbook recipe on JSON extraction with tool use matches her task. In Python, it defines a custom tool called `print_entities`. Its `input_schema` requires an `entities` array, and each item is an object with three required string fields: `name`, `type` (such as PERSON, ORGANIZATION or LOCATION) and `context`, which describes how the entity appears in the text.

Given a passage beginning "John works at Google in New York.", `claude-haiku-5-5` returned six entries in the sample run, including:

```python
{'name': 'Google', 'type': 'ORGANIZATION', 'context': 'John works at Google in New York.'}
```

Lucía can send her notes with the same tool and read the list from the tool call's input.